AWS account `804820989669` is the Anthropic account named in the Claude Console's setup files for customer-owned storage on Amazon S3. When you audit a bucket used with Enterprise Frontier Safeguards, a beta feature of Claude Platform, the account in your setup file is the one expected caller into the IAM roles created during setup. Compare it against each `AssumeRole` call into those roles in CloudTrail **Event history** in `us-east-2`.